The monitoring dashboard at an elevator maintenance company has a tile for each certificate that staff renew by hand. A developer is adding the deployment that connects Claude to the fault-report service and wonders whether the certificate on its proxy deserves a tile.

It depends on the certificate option. MCP tunnels in Claude Enterprise offer three: setup token, your own CA (certificate authority) and your own server certificate. Under the first two, the setup component of the tunnel stack, the deployed software, issues and renews the server certificate for the stack's proxy. Only "your own server certificate" has you issue it, and whoever issues it also checks and renews it.

This company deploys with `kubectl apply`, which requires your own server certificate, so the tile goes up and a named person owns the renewal. The CA's expiry needs tracking as well, under any of the three options.